**Keeping a mutable dispatch table when porting toml's encoder**

Subclass contracts in toml 0.10.2's encoder, numpy and CommentValue among them, work by mutating a dictionary that maps Python types to functions. A TypeScript port needs an equivalent structure for them to survive. The proposed equivalent of `{type: fn}` was:

```
Map<string|Function, fn>
```

Classes would be keyed by constructor reference, and other values by tags from a shared spec'd helper named `_py_type`: `'str' | 'bool' | 'int' | 'float' | 'list'`. This was Amendment 5, aimed at rulebook section S2, in the run1-toml difference report from Anthropic's code-migration-kit-with-claude-code repository.